**Your standards as the test for delegated work**

When AI has handled part of a creative project and the piece is done, one step remains: hold the finished work up against the standards you set for yourself. This recommendation comes from Claude Academy's AI Fluency for Creative Work course, where it appears as a takeaway of the lesson titled Delegation and Diligence, which covers when and how to apply AI to creative work.